Clocks, dates and temporary reminders are easy ways to edit a Claude API conversation by accident. Appending `Current time: 2026-09-02T15:04:05Z.` to the system prompt or `Today is 2026-09-02.` to the description of `lookup_order` makes one request differ from the next, and so does deleting a `<reminder>` text block from a user message already sent. Models with preserved thinking, such as Claude Mythos 5.1, then cannot keep the reasoning that follows the edit. The Python script `prefix_diff.py` locates the three at `system[0]`, at the named tool, and as `messages[2] (user) content[1] (text) removed`.